A wider range of content sources and deeper research by Claude were two improvements that Anthropic said it would deliver "in the coming weeks," counting from April 15, 2025. The statement was a plan at the time it was made. It appeared in the post that introduced Research, Claude's feature for searching across the web and a user's work context, together with the Google Workspace integration.